An administrator looking for a switch that turns on Claude's access to OneDrive files but not SharePoint files, or the reverse, won't find one. The permissions that file search depends on span both services: Files.Read.All, Files.ReadWrite.All or Sites.Read.All. For work or school accounts, the absence of a per-service file setting is part of how Claude's Microsoft 365 connector works.